**How to connect scores to evidence on a hillclimb results page**

A hillclimb in the Claude API skill's eval workflow improves an app over several rounds, scoring each variant on train cases and on held-out test cases. When you build your own results page in addition to `report.html`, a reader should be able to get from any number to the material behind it.

1. **Link the cells.** Point each score cell at its trace file wherever one exists.
2. **Describe the rounds.** For each round, print the first line of `change.md`, the file that describes that round's change, and show the round's diff.
3. **Explain the grades.** Next to a displayed grade, place what the case expects and the grader's reasoning. Check first whether the app under test can read the flow directory, where the page lives. If it can, omit the expected answers.
4. **Leave bulky material in its files.** Transcripts, tool results and large artifacts stay as links. One copy may be small, but there is one for every case, every rep (a repeated run of a case) and every round, so page size grows as cases x reps x rounds.
5. **Inline one thing.** Show the artifact that the grade depends on, and nothing larger in scope. Build a side-by-side transcript view only when the user requests one.
6. **Treat the test split more strictly.** For test cases, transcripts, artifacts and judge explanations are linked and never quoted or embedded, which overrides the inline content of steps 3 and 5.
7. **Limit quotations.** Reproduce a transcript line only if `change.md` already quotes it.

A path that comes from the data is linked only when it is a regular file resolving inside the flow directory.